Devon maintains a small Python script at a game studio. It posts to team chat whenever group-based roles disappear from one of the studio's Claude organizations, and it identifies the organization by an ID that looks like "org_01Ab...". A reviewer asks whether that is still the right field.

It is not. The script reads Claude's Compliance API feed, GET `/v1/compliance/activities`. In the `org_idp_connection_deleted` activity, which records the removal of an identity provider connection, each `role_mappings_removed` entry has an `organization_id` field that is deprecated. `organization_uuid` should be used instead. Because `organization_uuid` is not set on events recorded before the field existed, Devon keeps the deprecated field only as a fallback for older records:

```python
for m in activity.get("role_mappings_removed") or []:
    org = m.get("organization_uuid") or m["organization_id"]
```

Here `activity` is one parsed record from the response's `data` array.